Tomás is the engineer who mentions the team's Slack assistant most often during outages. After a noisy week, he worries that all those questions are eating into his personal allowance, and the finance lead asks him where the charges will show up.

With Claude Tag, the @Claude that lives in Slack channels, work done in a channel is not billed to an individual user's seat. It bills to an organization usage balance, and that balance has a spend limit. Anthropic's On-Call Kit says so in its TAG-SETUP.md guide, which also lists funding the balance and setting the limit among the tasks only an Owner of the Claude organization can do.

Tomás can tell finance to look at the organization's usage balance. One exception applies: a direct message with Claude runs on his own claude.ai seat and limits.